**Is `bedrock:CountTokens` needed for the Claude apps gateway?**

*I like to keep IAM policies minimal, and `bedrock:CountTokens` looks optional for our Claude apps gateway setup. What happens if I leave it off?*

Leaving it off can cost money. The permission lets the gateway count input tokens on an Amazon Bedrock upstream. Without it, the gateway or Claude Code can send a billed model request just to obtain a count. Grant `bedrock:CountTokens` to the gateway's AWS principal on the foundation-model ARNs, which for the built-in catalog in US regions means:

```
arn:aws:bedrock:*::foundation-model/anthropic.*
```

It goes alongside `bedrock:InvokeModel` and `bedrock:InvokeModelWithResponseStream`, which the principal needs on both the inference-profile ARNs and the foundation-model ARNs.